`$0` is never used as a placeholder for an unknown cost on a custom hillclimb results page, the HTML page that supplements `report.html` when a Claude app is improved round by round against an eval. The variant rows on that page include a cost column. Where a cost could not be computed, the entry reads "not measured", stating the gap in plain words.